**To confirm an attach worked, I diff the Slack channel's Claude Tag settings before and after. The diff is always empty. Bug?**

That's expected. Attaching a Bundle to a Slack channel or workspace doesn't change its settings, and detaching doesn't either. A Bundle's instructions also never appear in those settings, even when you read what applies in a channel, so the diff has nothing to pick up.

The attachment is recorded elsewhere, as a Bundle target, which represents one Bundle attached to one channel or workspace. Read that target to look at the attachment, and read the Bundle object to see the instructions, since it holds the Bundle's name, description, and instructions. All of this is in the Claude Tag API, a beta for Claude Enterprise organizations only.